The `build-agent` skill in Anthropic's Small Business plugin says that the corrections an owner makes while walking through a task usually mark the judgment points, and it reads their wording to tell two things apart. A definite statement like "we skip anything under USD 50" is a rule for the new skill. A hesitant reply like "hmm, depends" signals an approval gate, meaning a place where the new skill stops so that the owner can decide.